Noor is building a trip-planning assistant for a tour operator on Claude Managed Agents. Her customers live in many countries, and she wants the assistant's search results to suit the place where each customer is.

The beta Agents API defines an object for that purpose, `BetaManagedAgentsUserLocation`. It gives an approximate user location, and its stated use is search result localization, which means tailoring search results to a location.

Two details shape how Noor thinks about it. The location that the object describes is the user's, so the relevant place is where her customer is and not where the tour operator's office sits. It is also defined as approximate, so it stands for a rough location and not an exact position.